RileyBot's partnership with Anthropic depended on ethical alignment, which Anthropic's case study describes as crucial. Adam Webster, architect of the Claude-powered K-12 learning assistant, said: "As soon as I spoke to someone at Anthropic, I felt our missions were aligned." He pointed to a sense of "we want to be careful and do good," and called that super important when the subject is education and children.